# Decision guide: getting Claude Enterprise usage data into your own tools

A Claude Enterprise admin who wants to work with usage and spend data outside Claude has three routes: the spend report, the Analytics API, and OpenTelemetry. They differ in shape, scope, and setup.

| Route | What you get | Conditions |
|---|---|---|
| Spend report | A CSV with one row per member and model, showing product, requests, tokens, and spend | Exported from the analytics dashboard, up to 90 days back |
| Analytics API | Daily activity for each member, plus usage and cost by day, product, model, or group | Usage and cost data is in beta, and the Primary Owner alone can enable the API and create its key |
| OpenTelemetry | A stream of Claude Cowork events with each request's model, token counts, estimated cost, and duration | Flows into observability tools you already use |

**Choose the spend report** when a file is enough. An admin who wants last month's spend by member and model in a spreadsheet can pick the period and export it. A period further back than 90 days can't be exported this way.

**Choose the Analytics API** when your own tools should receive Claude's analytics as data. A cost breakdown by group or product belongs to the beta portion, so plan for that status, and bring in your Primary Owner early because nobody else can turn the API on.

**Choose OpenTelemetry** when your question is about individual requests in Cowork, such as which model handled them or how long they took. The stream consists of Cowork events, and the cost figure in each event is an estimate.